A thinking block, which carries Claude's reasoning in a Claude API conversation, does not accept `cache_control`. It still gets into the prompt cache, as part of the content that comes before a later cache breakpoint. For a tool loop, the timing is tied to the tool results: sending the request that contains them caches the history, and the thinking blocks in that history are included.